`content`, the field inside a `user` message, is where text goes when the Claude API's `count_tokens` endpoint counts it. That text can be a string or the full contents of a file, and the message sits in the `messages` list either way. The response reports the count as `input_tokens`. In the Anthropic Python SDK, a string is counted like this:

```python
from anthropic import Anthropic

client = Anthropic()
resp = client.messages.count_tokens(
    model="claude-opus-5-6",
    messages=[{"role": "user", "content": "List the open tasks."}],
)
print(resp.input_tokens)
```